**Giving a support ticket to a Managed Agents session**

Once a Claude Managed Agents session exists, the user's input reaches the agent as an event. To hand a triage agent a ticket, build the text, wrap it in a `text` content block, and place that block in a `user.message` event. The Python SDK method that sends it is `client.beta.sessions.events.send`.

```python
prompt = "Subject: " + ticket["subject"] + "\n\n" + ticket["body"]
event = {"type": "user.message", "content": [{"type": "text", "text": prompt}]}
client.beta.sessions.events.send(session.id, events=[event])
```

Here `ticket` is a dictionary with `subject` and `body` keys, and `session.id` comes from `client.beta.sessions.create`.